A release manager runs Claude Code in a headless session as part of a long job. Meanwhile a teammate keeps editing a mod stored in the project, and the manager does not want those edits picked up partway through the run.

Since Claude Code 2.1.321, headless sessions reload mods in `.claude/skills` when their files change. That is why the teammate's edits would take effect in the running session. The reloading can be turned off by setting an environment variable to `0`:

```bash
CLAUDE_CODE_PLUGIN_DIR_WATCH=0
```

With `CLAUDE_CODE_PLUGIN_DIR_WATCH=0` set, the headless session does not reload those mods on file changes. The teammate, who wants each saved edit to show up while testing in a headless session of her own, leaves the variable unset.